**Followed the link to the encryption keys settings in the Claude Console and landed on a page without them. Wrong URL?**

The URL may be right and the dropdown wrong. Customer-managed encryption keys (CMEK) for Claude Platform are listed under **Encryption keys** on the Data retention page:

```text
https://platform.claude.com/data-controls/retention#encryption-keys
```

When that section isn't showing, open the dropdown menu at the top of the page and select **Organization**. From there you can click **Add key** to register an Azure Key Vault key. Later, you select a workspace from a dropdown menu at the top of this page to attach the key. Setup also requires that CMEK is turned on for your organization and that you're an Organization Admin.